**Q: Settled on my benchmark rule in AI Fluency for Scientists. How do I save it?**

Stay in the course chat where you asked Claude for candidate rules and send this message:

```
Add the final rule to my benchmark skill.
```

That is the last step of lesson 39 in this Claude Academy course, which is in beta. The rule states what you will change in your work, and which check you will keep, once a benchmark item passes reliably. Run the benchmark again when the next model comes out, and let the saved rule tell you what to do with the result. Before saving, confirm that the rule keeps any check that protects patients or that a regulator requires.